**Q: What does `fast_supported` do, and is it safe to set on every model in self-hosted Claude Managed Agents?**

Setting `fast_supported` to `true` in a model's entry makes your server accept fast mode for that model where it is off by default: on `bedrock`, or on a model gateway in a format other than `anthropic-messages`. Don't apply it across the board. Set it only when your provider serves fast mode for that model, because otherwise agents that request it can be saved while their turns can fail.

Two providers need extra care. Fast mode isn't available with `vertex`. With `foundry`, setting `fast_supported` on the standard `claude-opus-5-5` model makes every turn fail for agents that request fast mode.